**One release changed both our history trimming and a few other things. Now the header says `unknown` / `blocks_removed`. Is the diagnosis broken?**

It is working as designed. In Claude API preserved thinking, which checks that the history before a replayed `thinking` block is unchanged, pattern `unknown` with kind `blocks_removed` or `blocks_replaced` covers two situations: a shortening of the history that the API doesn't name more specifically, and several edits at once.

Compare the requests with the `prefix_diff.py` script and read its attribution lines. Look for `messages[i..j] removed` or `replaced by 1 message(s)`. The fix is the one for truncation or compaction. Options include server-side compaction or context editing, and simple compaction, which sends a summary plus the new turn and nothing older.